**Q: Hallucinations seem like such a basic problem that I figure Anthropic's Bedrock prompt tutorial handles them in its Beginner chapters. Correct?**

No, that topic comes near the end. The Bedrock Edition of Anthropic's Prompt Engineering Interactive Tutorial, in the anthropics/courses GitHub repository, places Avoiding Hallucinations at Chapter 8, in the Advanced level. The Advanced level also includes Chapter 9, Building Complex Prompts (Industry Use Cases), which is the last of the course's 9 chapters. The Beginner level covers different ground: Basic Prompt Structure, Being Clear and Direct, and Assigning Roles. Because the course is meant to be followed in chapter order, you reach Chapter 8 after seven earlier chapters.